Shanice's team wrote three workflow scripts for Claude Code and lightly edited a built-in one. Her chart of which workflows run most shows all four under a single label, `custom`, while untouched built-in workflows appear by name.

That label comes from the `workflow.name` attribute on Claude Code's OpenTelemetry events. It holds the workflow script's `meta.name` and is emitted alongside `workflow.run_id`, the identifier of a Workflow tool run. Built-in names appear verbatim when the run executes the unmodified built-in script. User-authored names, including edited copies of built-in scripts, are replaced with `custom` unless this variable is set:

```bash
export OTEL_LOG_TOOL_DETAILS=1
```

With it set, events from the team's four scripts report their own names. Shanice has to build the chart from events, because `workflow.name` is never attached to metrics.